**Models in Claude's voice mode**

Voice mode, the feature for spoken conversations with Claude, can use the same Claude models as text chat, so it handles harder questions as well as quick ones. Which models are available depends on the user's plan. When turned on, voice mode starts with the model last used in text chat, for example Sonnet, Opus or Haiku, and automatically switches to the latest generation of that model. Claude Fable is an exception: it is not currently available in voice mode.